A marketplace for used furniture needs to sort a constant stream of buyer messages into categories, and each result has to return quickly enough to route a live chat. The developer is choosing a Claude model and may later move between clouds.

Claude Haiku 5.5, model ID `claude-haiku-5-5`, launched on October 7, 2026 as Anthropic's most capable model tuned for high-volume and latency-sensitive work. It has a 1M token context window, 128k max output tokens, and adaptive thinking with the effort parameter.

It is offered on five platforms:

- the Claude API
- Claude in Amazon Bedrock
- Claude Platform on AWS
- Claude Models on Google Cloud (Google managed)
- Claude in Microsoft Foundry

If the marketplace has code written for Claude Haiku 4.5, the developer should test it first, because such code can break on Claude Haiku 5.5.